Fitting a full essay, the curriculum standards and a student's historical performance into one prompt, while keeping the model focused on grading, is something the education company Dolly does on its platform for UK teachers. Owen Morgan, Dolly's CTO, credited this to one property of Claude, with no model version specified. "Claude's large context window was crucial," he said of Dolly's decision to choose Claude.